**Claude Tag settings and multi-workspace defaults**

Claude Tag settings, at `claude.ai/admin-settings/claude-tag`, is where the defaults for multi-workspace Slack channels are changed. A Claude organization owner can make the change. Those defaults are the access and settings on the **Slack** page, which apply in every workspace and are the only configuration Claude uses in a channel shared across Slack workspaces that all belong to the organization.